# First run of the productivity plugin's task-management skill: a timeline

The task-management skill, part of the productivity plugin in anthropics/knowledge-work-plugins, gives Claude setup steps for the first time a user interacts with tasks. They concern two files in the current working directory: the task list `TASKS.md` and a visual dashboard, `dashboard.html`, for managing tasks and memory.

**Standing rule for the task file.** The skill tells Claude always to use the `TASKS.md` in the current working directory. An existing file is read and written; a missing one is created from the template the skill supplies.

**Step 1: look for the dashboard.** On the first interaction with tasks, Claude is to check whether `dashboard.html` already exists in the current working directory.

**Step 2: copy it if missing.** If the file is not there, Claude is to copy it into the current working directory from this path:

```
${CLAUDE_PLUGIN_ROOT}/skills/dashboard.html
```

**Step 3: tell the user.** The skill gives the message to send: "I've added the dashboard. Run `/productivity:start` to set up the full system."

**Afterward: the board in use.** The dashboard's task board reads and writes the same `TASKS.md` that Claude uses. Changes made on the board are saved automatically. The board also watches the file for external changes, so it syncs when the file is edited via the CLI. Tasks can be reordered by drag and drop, and so can whole sections.